**Apart from searching, what tools does Enrichley give Claude for things like checking on a job or my account?**

The Enrichley plugin for Claude includes several account, job and reference tools. Account and context tools include `enrichley_get_account_status` and `enrichley_get_business_context`. Three tools deal with jobs: `enrichley_list_jobs`, `enrichley_get_job_status` and `enrichley_get_job_metadata`. For results and reference there are `enrichley_get_result_schema`, `enrichley_get_download_instructions` and `enrichley_get_usage_guide`. Completed prospect lists are downloaded from Enrichley itself. You work with the plugin in plain language inside Claude, with an Enrichley account that has an active subscription.